Expecting a steady heartbeat, the developer of a dog-boarding agent watches for its saved care notes to sync every 15 seconds and sees irregular gaps. `EnvironmentWorker`, the SDK worker for self-hosted Claude Managed Agents (beta), has no sync timer for attached memory stores. After each call to a tool that runs in the sandbox, it checks whether enough time has passed. The option `memory_sync_interval` is the shortest time between two syncs while the session runs, and 15 seconds is its default, so it is a floor and not a schedule. TypeScript calls it `memorySyncIntervalMs`, and Go calls it `MemorySyncInterval`.

He also wants to control what happens when the agent deletes an outdated feeding note locally. Whether the file is deleted from the store as well is governed by `memory_sync_deletions` (TypeScript: `memorySyncDeletions`; Go: `MemorySyncDeletions`).